The `(file)` marker in the startup log of a self-hosted Claude Managed Agents server shows that a value came from the settings file:

```
server.addr=0.0.0.0:8400 (file)
```

As it starts, the server logs each setting that you set, along with most defaults, and gives the origin of every logged value. A secret's value is not printed; the log shows `***` in its place.